To get the ext-apps library into a widget, the MCP server makes one substitution at startup and leaves the rest of the HTML static. It takes the `@modelcontextprotocol/ext-apps/app-with-deps` bundle, in a rewritten form that makes its exports available on `globalThis.ExtApps`, and puts it at the spot a comment marks in the widget file. In the templates of `build-mcp-app`, a skill of the `mcp-server-dev` plugin, that marker is `/*__EXT_APPS_BUNDLE__*/`, the only placeholder a widget contains.